Your first install's files stay intact if you begin a second MCP tunnel stack in Claude Enterprise from a fresh directory. On Helm, the files at stake are `rendered.yaml` and `values.yaml`, and the existing install should keep both. Separation also comes from naming. Pick something such as `mcp-tunnel-3` and give it to the new Helm release and to the namespace. The Secret that holds the certificates ends up with the same name, so a single install name covers all three.